Cache writes on Claude Opus 4.5 come in two durations with different prices. A 5-minute cache write is $6.25 per million tokens, and a 1-hour cache write is $10 per million tokens. Both are above the model's $5 base input price. A cache read is far below it, at $0.50 per million tokens, or 10% of base input. That percentage belongs to this model and should not be applied to all others, since prompt caching read rates differ across Claude models.